**Q: Our OpenTelemetry collector lives on the internal network only. Will it get events from Cowork sessions that run in the cloud?**

It won't. Events from Cowork cloud sessions are sent by Anthropic's servers, so the collector has to be reachable from the public internet to receive them. That exposure means you should configure the collector to require authentication. Create a credential whose only permission is sending events, and enter it as a header in the **OTLP headers** field in **Organization settings > Data and privacy**, for example:

```
Authorization=Bearer your-token
```

The endpoint URL has further requirements for cloud sessions, such as starting with `https://`. Cowork monitoring is available on Team and Enterprise plans.